To keep a parent customer from being counted twice in the QuickBooks sales-by-customer summary, filter on metadata type first. Rows marked as totals are removed and the parent's summary row stays, and only then does the ranking, summing or concentration calculation begin. The sales-by-product report needs no such filter, as it lacks a parent/child structure. This is the rule that `quickbooks-report-traps.md`, in Anthropic's Small Business plugin, sets for its skills.